Reading a device's ID, its name, or whether it is the selected one works the same way for every kind of hardware in the Zoom Video SDK for Windows. `getDeviceId()` supplies the ID and `getDeviceName()` the name, each as `const zchar_t*`, and `isSelectedDevice()` answers with a `bool`. These three calls apply to a camera, a mic or a speaker alike. In the Zoom plugin's Windows API reference they appear on `IZoomVideoSDKCameraDevice` for cameras, `IZoomVideoSDKMicDevice` for mics and `IZoomVideoSDKSpeakerDevice` for speakers.